**`respond_by` is `null` on a Safety Notice. No deadline on the case, then?**

The case deadline still applies. In Enterprise Frontier Safeguards (beta), `respond_by` states when Anthropic asks for an answer to the notice, and it may be `null`. Whatever it holds, it never extends the 7 calendar days to respond to a Safety Case, which count from the case's `created_at`.

How you answer depends on the notice's `kind.type`:

| `kind.type` | Your answer |
| --- | --- |
| `response_requested` | Write the response file for the Safety Case. |
| `question` | Contact your Anthropic account team. |

A third value, `warning`, marks a notice whose `message` holds the text of a warning from Anthropic.